Chats and documents that relate to a single legal matter can be gathered into one case in AI Lawyer. A skill in the AI Lawyer plugin on the Claude marketplace handles this grouping, from creating the case and moving material into it to setting standing instructions and giving an account of the case's contents. The skill's name is case-organization.